`to_json` is the generic tool used for flexible tool extraction with Claude on Amazon Bedrock, and its input schema is deliberately open. In the Python tool spec, the input schema sets `"json"` to type `"object"` and sets `"additionalProperties"` to `True`. With those two settings the tool accepts any JSON. Because the schema lists no particular fields, the exact requirements for the extracted data are written in the prompt that asks Claude to call the tool.